Six months ago, an engineer at an insurance broker wrote a prompt for Claude to condense policy documents, spot-checked three outputs and moved on. Account managers now mention that some digests ramble and others miss points, and he has no record of how the prompt performs.

The Claude Cookbook guide "Summarization with Claude" (August 2024) recommends regularly evaluating and refining a summarization approach. Its improvement loop gives him concrete steps. He analyzes results from Promptfoo, the evaluation tool the guide uses, to find strengths and weaknesses. He refines prompts to address specific issues such as conciseness or completeness, experiments with chunking strategies for long documents, tunes the `max_tokens` parameter and adds post-processing. Sampling parameters such as temperature are not supported on current Claude models, so they are not a tuning option. The evaluations may need refining too, when a check fails for the wrong reason.